Enabling `advisor` on a Claude Managed Agents agent gives its sessions another model to consult in the middle of a turn. An agent here is the persisted configuration created with `POST /v1/agents`, and a session is one run that references it. The setting sits inside the agent's `multiagent` configuration and has this shape:

```
advisor: {type: "enabled", model}
```

`type: "enabled"` switches the feature on, and `model` identifies the model that serves as the advisor.